**A nightly check that must never ask for a login**

Noor runs a nightly job that lists the tools of her company's MCP server. She had wrapped the command in a timeout script out of worry that it might try to open a browser or ask a question at 3 a.m.

The MCP Inspector CLI has a flag for such CI runs, `--stored-auth-only`:

```bash
mcp-inspector --cli "$URL" --transport http --stored-auth-only --method tools/list
```

With this flag the CLI never starts interactive OAuth and never opens a browser. It also never starts step-up, the re-authorization that happens when a request needs scopes the current token lacks. If the shared store used by the Inspector's clients holds a token, the CLI uses it. If there is none, the command fails immediately, so a token has to be in the store before the job runs.